`skills/rest-api/references/number-management.md` is a reference file in the Zoom plugin, a Claude plugin for planning, building and debugging Zoom integrations. The plugin lives under `partner-built/zoom-plugin` in Anthropic's `anthropics/knowledge-work-plugins` GitHub repository. The file is an endpoint inventory for the Zoom Number Management API, and it mirrors the official Zoom API Hub OpenAPI document for that product area, which is published at https://developers.zoom.us/api-hub/number-management/methods/endpoints.json.